Deleting a session's transcript is up to you in Claude Managed Agents: the session is a stateful resource, and the transcript is kept until you remove it. Eligibility for zero data retention (ZDR) is limited to self-hosted Managed Agents under Legacy ZDR, so other setups are ineligible. These terms apply to the webhooks feature, which is beta on both Claude Platform on AWS and the Claude API and uses the header value `managed-agents-2026-04-01`.